**Exit code 2 in Claude Code hooks**

Exit code 2 is the blocking error for Claude Code hooks: on events that can block, Claude Code stops the action. On an event such as `PreToolUse`, which fires before a tool call, the block holds when stdout is empty, plain text, unparseable JSON, or JSON that fails schema validation. In each of those cases the hook's stderr supplies the reason.

```bash
if [[ "$command" == rm* ]]; then
  echo "Blocked: rm commands are not allowed" >&2
  exit 2
fi
```

Here `$command` holds the Bash command read from the hook's input.